Removing bottlenecks for coding agents by giving them a reliable cloud dev environment is the job that Niteshift says it focuses on. The company explains that it can keep this focus because of what runs underneath: "Claude and the Claude Code harness power Niteshift's platform," according to its listing in the Claude Marketplace.